The `codec` and `dataOpt` fields of `setVideoParams`, the video configuration method of a client in Zoom's `@zoom/rtms` SDK, both take numeric codes. According to the RTMS SDK quickstart in the partner-built Zoom plugin (anthropics/knowledge-work-plugins), `codec` has three options: 5 for JPG, 6 for PNG and 7 for H.264. For `dataOpt`, the quickstart lists one option, 3, which selects the single active speaker.

```javascript
client.setVideoParams({
  contentType: 3,    // RAW_VIDEO
  codec: 7,          // 5=JPG, 6=PNG, 7=H.264
  resolution: 2,
  fps: 25,
  dataOpt: 3         // Single active speaker
});
```